**Q: Document review setup in the litigation-legal cold-start: what gets asked?**

Part D of the firm-associate path in the `/cold-start-interview` skill, from Anthropic's claude-for-legal litigation-legal plugin, first asks whether you have a privilege-log format, a chronology format or a review-protocol document Claude can read. If you don't, it asks about your eDiscovery platform (Everlaw, Relativity, DISCO, Aurora), the review protocol (coding categories and who makes privilege calls), the privilege log format, and key custodians and date range. If you didn't upload a priv-log or chronology format, Claude offers to write your review protocol and priv-log format up as a standalone reference you can share with a review team.